After a dropped connection, a fresh stream on a Claude Managed Agents session (beta) shows only what is emitted from its opening onward, which leaves a gap. The session's full event history fills it. Open the stream before listing that history, record the listed event IDs as seen, and then read live events while ignoring any ID that is already recorded. This stream-plus-history sequence is the procedure for reconnecting without missing events.